# How to test a supervisor's review of an aging report

This procedure follows the audit-support skill in Anthropic's finance plugin (knowledge-work-plugins repository), which supports SOX 404 control testing. The control under test is a supervisor's review of a system-generated aging report to assess reserves.

**Step 1: Classify the control.** The skill calls a control manual when people perform it using judgment, typically by reviewing and approving, as in customer credit approval or a physical inventory count. A manual control that relies on system-generated information being complete and accurate is an IT-dependent manual control. The aging report review is one of the skill's examples of that type, along with management's review of a system-generated exception report, a reconciliation built on system-generated trial balance data, and approval of transactions that a system-generated workflow identifies.

**Step 2: Test the manual part.** Examine the review, the approval and the follow-up on exceptions. The skill's five key attributes for manual controls supply the questions:
1. Did the right person, with proper authority, perform the control?
2. Did it happen within the required timeframe?
3. Does evidence of the review exist, such as a signature, initials, an email or a system log?
4. Was enough information available to the reviewer for an effective review?
5. Were exceptions identified and appropriately addressed?

**Step 3: Test the report.** The skill requires this in addition to step 2. The underlying report or data is IPE, short for Information Produced by the Entity. Test its completeness and accuracy to confirm that the data the supervisor relied on was complete and accurate.

**Step 4: Obtain professional review.** The skill provides no audit or legal advice, and it says that qualified financial professionals should review all testing workpapers and assessments.